At a small consultancy, the knowledge manager finds that AI use gets mentioned only when someone remembers at the last minute, usually as one hurried line. She has been chasing authors by email to fill the gap.

A sturdier fix is to build the AI diligence statement into the way work is done. Such a statement explains AI's role in a deliverable and commits the author to the final output. Anthropic's AI Fluency guidance gives organizations two practical steps that apply here. First, put the statement in templates and workflows so that it stops being an afterthought; she could add a standing section to the firm's report template. Second, celebrate thorough disclosures just as a thorough methods section in research would be celebrated. When a consultant describes their use of Claude and their review in careful detail, she can hold it up as good work.